**`external_user_id` in the single-user vault pattern (Java)**

`external_user_id` is the metadata key in Anthropic's Java SDK example of a Claude Managed Agents vault (beta), the store for MCP server credentials. Its value, `usr_abc123`, is the end user's ID in the developer's own system. The example models a vault for one person: the vault is named "Alice", and the credential added to it is named "Alice's Slack".

```java
VaultCreateParams.builder()
    .displayName("Alice")
    .metadata(VaultCreateParams.Metadata.builder()
        .putAdditionalProperty("external_user_id", JsonValue.from("usr_abc123"))
        .build())
    .build();
```